**Q: New to this. If I add MuleSoft to Claude, can it show me how busy my services are and what they cost?**

That is the job of the Monitor feature. According to the MuleSoft listing in the Claude marketplace, Monitor, one of four key features of the MuleSoft MCP (Model Context Protocol) server, tracks three things: traffic, cost and performance. The listing says it does this across every service and presents the result in a consolidated view, meaning one combined view of all the services. The other three key features are Scan, Discover and Govern.